**One variable for all local sessions in the Code tab**

Variables added to a saved local environment in Claude Desktop reach only the sessions started from it. To cover every local Claude Code session instead, put the variable in `~/.claude/settings.json` under the `env` key. The value there has no effect if Desktop already launches the session with that same variable in its environment, because Claude Code disregards it in that case.